**Q: `static_bearer` credentials have no OAuth refresh, so I assumed sandbox code may keep creating them. Am I right?**

You aren't. From a `limited` cloud sandbox in Claude Managed Agents (beta, header `managed-agents-2026-04-01`), these vault credential calls return 403:

- Creating an `mcp_oauth` or `static_bearer` credential with no `refresh` block
- Creating an `environment_variable` credential
- Updating the `auth` of any of them

In C# and Go the fields are `Auth` and `Refresh`. Timing depends on who owns the key. With another organization's key, the 403 rolls out in stages from December 14, 2026. With the session's organization's key, it starts at a later date. An `mcp_oauth` call that includes `refresh` is different: it already fails with 403. Move these calls out even while they work.